**Getting a delisted plugin back into Anthropic's directory**

A plugin that its developer removed from Anthropic's directory can return, but the return is not guaranteed. The developer asks for it, and the directory may put the listing back directly or pass the request to a reviewer. It can also be declined. To make the request, open the plugin from **Submissions** in the developer portal at claude.ai/directory/manage and select **Relist plugin** on its page.